Saving the full response is part of implementing streaming in a Claude support chatbot. Streaming shows the reply progressively, one chunk of text at a time, and the save mechanism keeps the complete reply. Its purpose is to let users view the response if they navigate away and return. A developer implements it alongside the Anthropic Streaming API and a front end that handles and displays incoming chunks.